**Q: What can go inside a system-role message in the Claude C# SDK v13? My `List<ContentBlockParam>` is rejected there.**

Starting with `Anthropic` 13.0.0, which sends API version `2026-10-21`, a system message no longer shares its content class with the other roles. There are two dedicated classes:

- `SystemMessageParamContent` holds a string or a list of `TextBlockParam`.
- `BetaSystemMessageParamContent`, for the beta types, holds a string or a list of `SystemMessageContentBlock`.

A `List<ContentBlockParam>` doesn't convert to the first any longer, and a `List<BetaContentBlockParam>` doesn't convert to the second. Change the element type of the list that you build for the system message: `TextBlockParam` outside beta, and `SystemMessageContentBlock` in beta. If the system message is plain text, a string is accepted by both classes and avoids the list altogether.